A wedding seating planner lets Claude reason at length about who sits with whom, and couples refine the plan over many turns. The developer wants that lengthy reasoning reused and tried to flag it for storage directly.

On the Claude Messages API, the reasoning arrives in thinking blocks, and prompt caching doesn't allow them to be cached directly with `cache_control`. They can still end up in the cache: when thinking blocks appear in previous assistant turns, they can be cached alongside the other content. The developer should leave them unmarked and place the breakpoint on a cacheable block later in the conversation, such as a text block. Automatic caching, a single top-level `cache_control` field, picks the last cacheable block itself.

The planner's cost estimates need to include this reasoning, because thinking blocks cached this way count as input tokens when they are read from the cache.